A ferry operator's owner says that she edited "the instructions" in claude.ai, but the developer's export of the #crew-rota Slack channel shows the same text as yesterday. They may be talking about two different fields with similar names.

In claude.ai, **Channel instructions** is the label for the `instructions` setting of the Claude Tag API (`Instructions` in C# and Go), a beta API available to Claude Enterprise organizations only. It holds standing guidance that Claude reads in every session, and it is one of six settings, alongside `enabled`, `model`, `environment_id`, `guest_policy` and `reply_mode`.

The shorter label, **Instructions**, belongs to a Bundle's instructions, which are separate from those six settings. The developer should ask which label the owner saw. If she wants to change what the channel's `instructions` setting holds, the field to edit is **Channel instructions** on the channel's page.